**Design note: which Claude Code setup commands belong in a team standard**

*Goal:* decide how four Claude Code commands should figure in a shared setup checklist, given what each changes and what each requires.

**`/auto-mode-setup`: include, with version guidance.** It drafts `autoMode.environment` entries from the project and recent sessions. The developer reviews the draft and saves it to user settings. The minimum version depends on how the developer signs in: v2.1.283 or later on an Enterprise plan or with a Claude Console API key, and v2.1.228 or later on a Pro, Max, Ultra or Team plan, rising to v2.1.233 on native Windows.

**`/autocompact [auto|<tokens>]`: include, noting that the value is saved.** It sets the auto-compact window, which is how full the context window gets before Claude Code compacts automatically. A size such as `500k` takes effect in the current session and is also written to user settings. `/autocompact auto` restores the window tuned for the model, and the bare command opens a dialog showing the current window. Version 2.1.221 or later is required.

**`/advisor [model|off]`: do not build on it.** The advisor tool consults a second model for guidance at key moments during a task, and this command enables or disables it. Accepted models are `fable`, `opus`, `sonnet` or a full model ID, with `fable` requiring Fable access. The advisor is deprecated and turns off starting in January 2027.

**`/access`: list as informational.** It shows the verification programs the account is in, for example the Cyber Verification Program, as a read-only list. Developers need both a Claude subscription and Claude Code v2.1.334 or later to use it.